**Q: We've disabled several built-in tools for Claude Code in the Enterprise Admin Console. Surely plugins with mods are held to the same rules?**

The mod's own actions aren't. A mod runs code as the developer, whether it comes in an installed plugin, is loaded with `--plugin-dir`, or is written by Claude. Your deny rules, **Disabled built-in tools**, and **Built-in tool policy** don't apply to what the mod itself does. To limit this, add the following to your JSON in the console:

```json
{
  "allowManagedHooksOnly": true
}
```

This setting has a cost. It also stops developers' own hooks, as well as hooks and mods in plugins that developers add, including plugins from your organization's **Plugin marketplaces**.